When a reader logs in, a library's chat assistant should gain two abilities at once. Renewing loans was declared on the first request with `defer_loading: true`. Checking branch hours was built afterward and never declared.

One system message on the Claude API can cover both, because a `tool_addition` block has two forms. `tool_reference` offers an already declared tool by name, and `tool_definition` defines a new one:

```json
{
  "role": "system",
  "content": [
    { "type": "tool_addition", "tool": { "type": "tool_reference", "name": "renew_loan" } },
    {
      "type": "tool_addition",
      "tool": {
        "type": "tool_definition",
        "definition": {
          "name": "branch_hours",
          "description": "Get opening hours for a branch.",
          "input_schema": {
            "type": "object",
            "properties": { "branch": { "type": "string" } },
            "required": ["branch"]
          }
        }
      }
    }
  ]
}
```

The `tool_definition` form requires the beta header `inline-tools-2026-09-15`, so this request must send it, on a platform that accepts it.